Organization-wide limits on Claude Platform always apply, whatever spend or rate limits the individual workspaces have been given. If the workspace limits add up to more than the organization's limit, the organization's limit still governs. The organization's limits also serve as the starting point: a workspace whose limits have not been set has limits that match the organization's.